**I'd rather use the desktop app than a terminal, but my company gets Claude through a cloud provider. Am I stuck with the CLI?**

You aren't. Claude Code Desktop normally requires signing in with a claude.ai account, but it has partial support on cloud providers via Claude Desktop on 3P, which runs the Code tab on its supported cloud providers. That route covers Amazon Bedrock, Microsoft Foundry, Google Cloud (Google managed), Claude Platform on AWS, and Google Cloud (Anthropic managed).

Check your app version if you're on either of the last two. Claude Platform on AWS and Google Cloud (Anthropic managed) both need Claude Desktop v19.9903.0 or later.